Marisol joined a small animal rescue charity as a development associate two months ago. She has a stack of thank-you notes to write after the spring appeal and suspects Claude could speed things up, but she is careful with supporters' details and is unsure whether the spreadsheet of names should go into an AI tool at all.

Claude Academy has a tutorial built around this hesitation, called "Claude for nonprofits in action: AI policy". It follows a nonprofit development associate with thank-you letters to write who puts the question to Claude directly: "Can I put our donor list into Claude?" Because she takes care with donor information, she asks it before she connects any tools and before she shares the list. Marisol can follow the same order and raise the question with Claude first, while the spreadsheet is still unshared.